`ChIPseeker` and `GenomicRanges` are the R libraries that the bio-research plugin's nf-core/atacseq 2.1.2 reference (anthropics/knowledge-work-plugins) loads for downstream peak annotation. The code reads `consensus_peaks.bed`, the peaks merged across replicates, with `import()` and passes them to `annotatePeak()` with `TxDb.Hsapiens.UCSC.hg38.knownGene` as the `TxDb` argument:

```r
library(ChIPseeker)
library(GenomicRanges)
peaks <- import("consensus_peaks.bed")
peakAnno <- annotatePeak(peaks, TxDb = TxDb.Hsapiens.UCSC.hg38.knownGene)
```